**An unfamiliar line about global configuration**

In her first week at a design agency, a junior front-end developer opens Claude Code and reads this:

```text
Your organization may apply global configuration to Claude Code
```

She stops typing, wondering whether she must accept something or file a help-desk ticket before continuing.

No action is needed. The message is a notice that Claude Code shows to Team and Enterprise users, and she can keep working. It relates to the fact that her organization can configure Claude Code centrally, for example with server-managed settings, which organization Owners edit in the claude.ai console. The notice differs from the security approval dialog. That dialog asks the user to accept particular delivered settings, such as hooks or shell commands, and Claude Code exits if the user rejects them.